A backend engineer at a museum must paste a client library into his widget's HTML so the page's script can reach it through a global, but the library file ends in an `export` statement. The `build-mcp-app` skill (`mcp-server-dev` plugin, anthropics/claude-plugins-official) shows the conversion. It gets `require` from `createRequire(import.meta.url)`, reads the resolved `app-with-deps` file, and uses a regex to turn the trailing `export{...}` into a `globalThis.ExtApps={...}` object, so each `local as exported` entry becomes `exported:local`:

```typescript
const require = createRequire(import.meta.url);

const bundle = readFileSync(
  require.resolve("@modelcontextprotocol/ext-apps/app-with-deps"), "utf8",
).replace(/export\{([^}]+)\};?\s*$/, (_, body) =>
  "globalThis.ExtApps={" +
  body.split(",").map((p) => {
    const [local, exported] = p.split(" as ").map((s) => s.trim());
    return `${exported ?? local}:${local}`;
  }).join(",") + "};",
);

const pickerHtml = readFileSync("./widgets/picker.html", "utf8")
  .replace("/*__EXT_APPS_BUNDLE__*/", () => bundle);
```

An entry without `as` keeps its local name on both sides. The last call inserts the result at the widget's placeholder. `readFileSync` comes from `node:fs` and `createRequire` from `node:module`.